"Do we need a firewall exception for a direct internet route?" asks a platform engineer at a car-parts wholesaler. Every server in the data center sends web traffic through one shared HTTP gateway, and sales staff want Claude to look up part numbers on an internal catalog server.

The wholesaler is on Claude Enterprise and has been granted access to MCP tunnels, which let claude.ai use a private Model Context Protocol (MCP) server as a custom connector. The tunnel stack, the set of containers that runs in the company's network, needs outbound connections to Anthropic, and it can make them through an HTTP forward proxy, a server that relays outgoing traffic for internal machines. The existing gateway can therefore carry the stack's connections. The engineer applies the forward proxy settings from the tunnel's network requirements, which also list hostnames and ports, and then tests the connector from Claude.